**Inside and outside the starter pack: comparing the policy-starter sections**

In Anthropic's claude-for-legal repository, the ai-governance-legal plugin's policy-starter skill offers ten numbered sections for a draft AI usage policy. For a firm or in-house legal team that has never had a policy, it names six as a default starter pack and suggests skipping four for v1.

**In the default starter pack**

| No. | Section | What it covers |
|---|---|---|
| 1 | Scope | Who the policy applies to (all staff, certain roles, contractors), which tools (GenAI only, all AI, specific vendors), what data is in or out |
| 2 | Permitted and prohibited uses | Approved categories, red lines, "ask first" cases |
| 3 | Approval and review | Who approves a new tool, who approves a new use case, how the request is filed, the SLA |
| 4 | Disclosure | To clients (for firms), courts, counterparties, employees, end users of an AI feature |
| 5 | Data handling | Where confidential, client or privileged data can go, data residency, vendor retention terms, training-on-data posture |
| 9 | Review cadence and ownership | How often the policy is updated, who owns updates, how changes are communicated |

**Suggested to skip for v1**

| No. | Section | What it covers |
|---|---|---|
| 6 | Training and certification | Who must take training, on what cadence, consequences for non-completion |
| 7 | Incidents and reporting | What counts as an AI incident, how to report it, who handles it |
| 8 | Enforcement | What happens on a violation, linked to the disciplinary framework |
| 10 | Glossary | Defined terms such as GenAI, approved tool, high-risk use, consequential decision, confidential data |

The split is a default for first-time teams, and the user's picks determine which sections are drafted.